Pairing `--on-work` with `ant beta:worker run` is how the `ant` CLI gives every session of a self-hosted Claude Managed Agents (beta) environment a sandbox of its own. The poller calls your script once per claimed work item:

```bash
ant beta:worker poll --on-work ./start-sandbox.sh
```

Here `start-sandbox.sh` is a script that you write to launch the sandbox, whose entrypoint is `ant beta:worker run`. Leave the flag off, and the poller runs each session and its tools in process.